**Forum answer: "Do I need a separate Claude call for every hobby-board post?"**

*Asked:* My Python service moderates posts on a model-railway board through the Claude API, one request per post. Posts wait in a queue until morning anyway. Can I spend less?

*Answered:* Your queue is the deciding detail. Since nothing has to be judged in real time and cost is what you want to reduce, put several posts into the context of one prompt and have Claude assess which of them should be moderated.

Anthropic's example of this pattern is a Python function called `batch_moderate_messages`. You pass it `messages`, the texts to evaluate, and `unsafe_categories`, the names of the categories you treat as unsafe. It writes both into one `assessment_prompt`, calls the Claude API once for the whole group, and hands back the parsed JSON assessment:

```python
response_obj = batch_moderate_messages(user_comments, unsafe_categories)
```

If your service grew out of Anthropic's single-message function `moderate_message_with_definitions`, two things will look different.

First, the reply changes shape. The single-message format carries a Boolean `"violation"` field about one message. The batch format has a `"violations"` key whose value lists the messages that contain violations.

Second, the categories are leaner. The batch example sends bare names, built with `"\n".join(unsafe_categories)`, whereas the single-message function pairs every category with a definition.

Parsing takes two lines:

```python
text_block = next(block for block in response.content if block.type == "text")
assessment = json.loads(text_block.text)
```

Here `response` is the result of `client.messages.create`. The first text block goes to `json.loads` untouched, so keep the prompt's instructions that ask for ONLY a JSON object and forbid markdown formatting and code fences.